**We use Argo CD for most things, and one team runs plain Docker Compose. Which deployment tools work for a new MCP tunnel stack in Claude Enterprise?**

Both of yours do. A new tunnel stack can be deployed with Helm, Argo CD, `kubectl apply` or Kustomize, and it can also be deployed on a Linux host with Docker Compose.

The tool can affect your certificate choice. Deploying with `kubectl apply` or Kustomize requires the "your own server certificate" option, in which you create the certificate authority (CA) and also issue and renew the server certificate for the stack's proxy. For a new install, follow the Helm or Docker Compose setup instructions from their start.